# Troubleshooting List Plugin Marketplaces results

These entries cover `GET https://api.anthropic.com/v1/organizations/plugin_marketplaces` in the Claude Plugins API. The API serves Claude Enterprise organizations only, which excludes Claude Platform (Claude Console) organizations and organizations with HIPAA readiness enabled.

**Anthropic's catalog is missing from the list.** This is expected. The `source` field says where a marketplace's Plugins come from, and `directory` means Anthropic's own catalog. Although the endpoint's sample response shows `"source": "directory"`, the endpoint never lists that catalog. Listed marketplaces have `manual` when Plugins are uploaded, or `github`, `gitlab` or `public_git` when Plugins are synchronized from a Git repository.

**My parser rejects an unfamiliar `source`.** A value the API does not yet name is returned as stored, so the parser should tolerate strings outside the named set.

**`last_sync_ended_at` and `last_sync_read_sha` are null.** Both are null for a marketplace that is not synchronized from a repository, such as a `manual` one. `last_sync_read_sha` is also null until a synchronization attempt has first read the repository.

**I am unsure how to parse the populated values.** `created_at` and `last_sync_ended_at` are RFC 3339 timestamps like `2026-03-14T09:26:53.589793Z`. `last_sync_read_sha` is a commit SHA like `9fceb02d0ae598e95dc970b74767f19372d61af8`.

**My schema does not match the objects.** Compare it with the full field list for a marketplace: `type` (always `"plugin_marketplace"`), `id`, `name`, `owner`, `source`, `created_at`, `default_installation_preference`, `sync_status`, `last_sync_ended_at` and `last_sync_read_sha`.